**If a tool hits a failure I expected, I just raise `ToolError` and the model gets told about it, correct?**

Correct. In the Anthropic Python SDK, tools raise `ToolError` for an expected failure, and the tool runner sends it to the model as an `is_error` result. The CLAUDE.md contributor guide in anthropics/anthropic-sdk-python states this as the convention for tools.

One companion rule matters when a tool failure recurs. If the same error is raised from more than one place, it gets a named subclass of `ToolError`, with one subclass per failure, while a message used once can stay inline at the point where it is raised.